`createMeeting(tokenBroker, userId, payload)` is the meeting-creation function in the Zoom plugin's orchestration guide for Claude. Its inner `call()` gets a token from the `TokenBroker` cache and POSTs the JSON payload to `https://api.zoom.us/v2/users/${encodeURIComponent(userId)}/meetings` with a Bearer header. The response handling is:

```ts
let res = await call();
if (res.status === 401) {
  await tokenBroker.forceRefresh();
  res = await call(); // retry once with fresh token
}

if (!res.ok) throw new Error(`create_meeting_failed:${res.status}`);
return res.json();
```

A 401 leads to a forced token refresh and a single retry, and a response that is still not OK throws.